The Claude Code prompt library includes three testing entries. "Write tests, run them, fix failures" covers code that already exists:

```text
write tests for app/parsers/feed.py, run them, and fix any failures
```

"Drive implementation from tests" puts the tests ahead of the code:

```text
write tests for the password reset flow first, then implement it until they pass
```

"Fill gaps from a coverage report" works from a coverage file toward a threshold:

```text
read coverage/coverage-summary.json and add tests for the lowest-covered files until each is above 80%
```